**Someone mentioned Anthropic made a tiny desk pet for Claude. What does it actually do?**

That is claude-desktop-buddy, a desk pet that Anthropic built on ESP32 as an example of a maker device that connects to Claude for macOS and Windows over BLE (Bluetooth Low Energy). The pet lives off permission approvals and interaction with Claude.

Its behavior follows your activity. It sleeps when nothing is happening and wakes when sessions start. When an approval prompt is waiting, it gets visibly impatient, and you can approve or deny that prompt right from the device. The code is in the GitHub repository anthropics/claude-desktop-buddy.